**Authenticating a command-line request for an RBAC Role**

To fetch a role-based access control (RBAC) Role from the command line, put the API key after the word `Bearer` in an `Authorization` header and append the role's ID to `https://api.anthropic.com/v1/organizations/rbac_roles/`. The optional `anthropic-version` header is set to `2026-10-21` here:

```bash
curl https://api.anthropic.com/v1/organizations/rbac_roles/$RBAC_ROLE_ID \
    -H 'anthropic-version: 2026-10-21' \
    -H "Authorization: Bearer $ANTHROPIC_API_KEY"
```

This curl command calls the Claude API's Get RBAC Role endpoint, which works for Claude Enterprise organizations only.